**Since the roles are gone anyway, can we rebuild them more neatly?**

*A cleanup job wiped the IAM roles that give Anthropic access to our Enterprise Frontier Safeguards bucket on Amazon S3. I'd love to rename `anthropic-efs-ingest` to fit our naming scheme while I'm in there.*

Leave the redesign out of it. When something removes Anthropic's access to a customer-owned bucket in EFS (beta), the IAM roles have to be restored exactly as they were.

Roles with fixed names, such as `anthropic-efs-ingest`, call for restoring that same setup. Use the file you deployed as your reference, and don't move the setup to a different setup file. The restore steps depend on whether you used CloudFormation, Terraform or your own tooling. With CloudFormation, leave the stack alone and contact your Anthropic account team at once.